**Q: I've had Claude for Desktop installed for ages. I added my MCP server to the config with the app open and expected it to appear right away. Did I skip a step?**

Probably two. To test a Model Context Protocol (MCP) server with Claude for Desktop, the app should be on its latest version, so update your existing copy. Anyone who doesn't have it yet can install the latest version from https://claude.ai/download.

The other step comes after editing `claude_desktop_config.json`, the file where servers are listed under the `mcpServers` key: save the file, then restart Claude for Desktop. The full order is to install or update the app, add the server entry, save, and restart. The MCP UI elements show up only if at least one server is properly configured.